Ingrid asked Claude Code to keep an eye on a long build without saying how often. She expected the prompt to re-run now and then, but Claude started a background script and began receiving its output line by line.

What she saw was the Monitor tool. When `/loop` is given a prompt with no interval, the schedule is dynamic, and in a session where the Monitor tool is available, Claude may use Monitor directly for the request. Her command looked like this:

```text
/loop check whether the build finished
```

Monitor runs a background script and streams each output line back to Claude. That avoids polling altogether, and it is often more token-efficient and more responsive than re-running a prompt on an interval. Claude can only take this route in sessions where the Monitor tool is available.